An on-call engineer at a news site notices that Claude API consumption jumped on Tuesday. His daily totals show that it happened but not when, and he is about to dig through application logs.

The Messages Usage API (`usage_report/messages`) in Anthropic's Admin API can narrow it down. It returns token consumption in time buckets, fixed intervals of aggregated usage, and the `bucket_width` parameter chooses among three sizes:

- `1m` (1 minute): high-resolution analysis, at most 1440 buckets per request
- `1h` (1 hour): medium resolution, at most 168 buckets per request
- `1d` (1 day): daily analysis, at most 31 buckets per request

Using an Admin API key (`sk-ant-admin...`), he can request the week at `1h`, since 168 hours covers seven days, then request Tuesday at `1m`, since 1440 minutes covers one day. The separate Cost API (`cost_report`) supports only `1d`.